`deny_message_enabled` is a boolean field inside the `inference_hooks_configuration` value that the Compliance API returns from `GET /v1/compliance/organizations/{organization_id}/settings`. It says whether the blocked prompt message for Inference hooks is turned on. When the message is on, the administrator's text is added to the error shown for a denied request, and a default is added instead when none is configured.